**Q: I keep seeing "authorization server discovery" in the MCP spec. What does it actually cover?**

In the Model Context Protocol (MCP) specification, version 2026-07-28, authorization server discovery covers two things, one on each side of the connection. The first is how an MCP server advertises the authorization servers associated with it, so that an MCP client knows where to go. An authorization server is the OAuth 2.0 server that issues client identifiers and access tokens. The second is the process the client then follows to determine that authorization server's endpoints and the capabilities it supports. Put in order, the MCP server points to an authorization server, and the client looks up that authorization server's details.